**New admin here. When does Claude Team actually charge us, at the start of the period or the end? And what decides the amount?**

The charge comes at the start. Your Claude Team plan's payment method on file is billed at the beginning of each billing cycle. The amount depends on how many seats are on the plan at that moment, so a team that begins a cycle with 12 seats is billed for 12 seats. Mid-cycle growth is handled separately: if you add members or upgrade seats during the cycle, the prorated amount is charged immediately.